**Restricted mode in Claude Code (`--restricted`)**

Restricted mode in Claude Code rules out two things. It does not support the `bypassPermissions` permission mode, and asking for it gives `Error: bypassPermissions not supported in restricted mode`. A session started with the `--restricted` flag also cannot create cloud sessions, the cloud surface that wraps the same Claude Code CLI. Trying to create one from such a session produces `Cloud sessions cannot be created from a --restricted session`.